**Letting analysts script Claude's tools in sandboxed sessions**

A team of data analysts at a logistics firm asks their administrator whether Claude could write one script that calls its tools instead of making each call separately. Their laptops run Claude Desktop on third-party (3P), and their Code sessions use the sandbox.

The feature they want is Code Mode, an experimental Claude Code feature in which Claude writes scripts that call its tools. From Claude Desktop 19.39161.0, an administrator can let users turn it on in Code sessions that use the sandbox, starting with the `codeModeWithSandboxEnabled` key.

The administrator should weigh the risk first. Claude's scripts run outside the sandbox. If a web page or a file misleads Claude, a script can act with the analyst's full access and reach hosts that aren't listed in `allowedEgressHosts`, the list of hosts that shell commands can reach.